**Q: A friend told me Era Context is basically just a balance checker for Claude. I'd like to tell it something like "here's my goal" and work from there. Is my friend right that it can't do that?**

Your friend's description is narrower than what the plugin advertises. The Claude marketplace listing for Era Context, a personal finance plugin, calls it "a secure place to manage your finances" and names four things that users can do: set up automations, fix overspending, figure out their portfolio, or tell Claude a goal and get their full financial life in context. The last item matches what you want. Balance checking is there too, as the tool `accounts__check_account_balance`, but it is one tool among 24. The description of Era Context as secure is the listing's own claim.